**`ClaudeOrganizationSettingsUpdated` and its `updates` array**

`ClaudeOrganizationSettingsUpdated` is an activity returned by the Compliance API activity feed, `GET /v1/compliance/activities`. It carries an `updates` array, and changes to an organization's Claude Desktop settings and computer use settings appear as entries in that array. Each entry has three fields. `type` names the kind of change, such as `claude_desktop_workspace_folders_disabled` or `claude_computer_use_enabled`. `current_value` holds the value right after the change, and `previous_value` holds the value right before it.

```json
{
  "type": "claude_computer_use_enabled",
  "current_value": true,
  "previous_value": false
}
```